A technical writer, Hana, packaged her style-checking instructions as a skill in a Claude Code plugin. When she listed the skill in the plugin's manifest, she gave the path of the instruction file itself, which seemed the obvious choice.

In Claude Code, a skill is a directory containing `SKILL.md`, and a `skills` entry in the manifest must name that directory. When the entry points at the file, `claude plugin validate` prints:

```text
Path is a file; skills entries must be directories containing SKILL.md
```

Hana fixes it by pointing the entry at the parent directory, the folder that holds `SKILL.md`. If her `SKILL.md` sits directly in the plugin root, the entry should be `.` instead. She then runs `claude plugin validate <path>` once more to confirm that the message is gone.